The system prompt for Claude Fable 5.2 on claude.ai and the Claude apps is public. Anthropic publishes it in the system prompts part of the Claude Platform release notes, at https://platform.claude.com/docs/en/release-notes/system-prompts/claude-fable-5-2. The published text is specifically the prompt that Claude Fable 5.2 (`claude-fable-5-2`) uses on claude.ai and in the Claude apps.